**Q: Counting PRs to measure Claude Code feels misleading to me, since a one-line typo fix counts the same as a whole feature. Am I wrong to worry?**

The concern is valid, and Anthropic raises the same one: a typo fix and a feature release are each one pull request (PR). Its advice is to count merged PRs of a defined class instead. Claude opens the PR, and a person decides whether it ships. Labels such as hotfix or feature release, the ticket ID, and whether Claude was involved make those PRs easy to find in systems you already run.

Some work never becomes a PR, such as a service cutover or an incident closed at its root cause. Anthropic applies the same rule there: count one finished thing, where it lands.